**Trying a second approach from the middle of a conversation**

Halfway through planning a database migration with an agent, Oskar wants to explore two designs that share the same background discussion. His workaround has been to start a new conversation and paste in everything discussed so far, which is slow and easy to get wrong.

His tool is built on the Claude Agent SDK for TypeScript, which has a function for exactly this case. Version 0.2.76 added `forkSession` for branching conversations from a point:

```ts
forkSession(sessionId, opts?)
```

The first argument is the ID of the session to branch, and the options argument is optional. Oskar can add a "try another design" button that calls it with the ID of the planning session. His project needs SDK version 0.2.76 or later for the function to be available.